**After I change the budget on a capped-out Claude Managed Agents session, which event do I send to wake the agent up?**

None is needed. When work in a Claude Managed Agents (beta) session has paused because the session reached its cap, the budget update itself resumes it automatically. Both kinds of update have this effect: replacing the cap with a new `max_list_cost` (in cents, so "500" is $5), and removing the budget with `"budget": null`. A replacement must be strictly greater than the session's consumed list cost, and a removal can't be undone. These updates are for sessions that were created with a budget; a session created without one can't be given a budget later.